Adding an item to stored UI state from an action in the email-agent demo (anthropics/claude-agent-sdk-demos) follows a read, modify, save sequence. The read may return no state, so the TypeScript handler checks for that case and falls back to a default such as `{ items: [], count: 0 }` before changing anything. The awaited calls that open and close the sequence are `context.uiState.get` and `context.uiState.set`, both reached through the handler's `ActionContext`.

```typescript
// MyState has items and count; stateId is 'my_state'
let state = await context.uiState.get<MyState>(stateId);
if (!state) { state = { items: [], count: 0 }; }
state.items.push({ id: `item_${Date.now()}`, name: params.name });
state.count++;
await context.uiState.set(stateId, state);
```